A recommended model that the caller can't access is of no use when a Claude API request is refused, and some refusal categories might have no accessible one. Under the server-side fallback beta, that is a possible reason a request set to `"default"` was not retried. Rule out an excluded category first, since those are never retried. Then, if the requested model has permitted fallback models, try naming them explicitly in `fallbacks`.